A new PHPStan report on an array message, after upgrading the Claude API PHP SDK to API version `2026-10-21`, can come from an enum case in the `'role'` key. The array works at run time, and a string such as `'assistant'` clears the report. Message objects are stricter. To get another role, construct that role's class:

```php
AssistantMessageParam::with('Hello');
```

PHP throws a `TypeError` when a `Role` case, rather than the string, is passed to `withRole()`.